**Q: My repo has an `AGENTS.md`, and Claude Code seems to be following it even though I never configured that. What's loading it, and can I stop it?**

A built-in mod named `cc-plugin-agents-md` does that. Mods are plugins whose code runs inside Claude Code, and some of Claude Code's own features are built this way. This one loads `AGENTS.md` as project instructions, and it's on in every session apart from the ones that can't read `AGENTS.md`.

You have two ways to stop it: disable the mod in `/plugin`, or choose which instruction files load. It's listed on the **Built-in** tab, or the **Installed** tab before v2.1.333. Since it's built in, `disableAllHooks`, `--bare`, and `--safe-mode` don't switch it off in the way they stop installed mods.